Jack Hayford, engineering lead for Outtake's agent platform, described giving an agent powerful open-ended tools such as a filesystem and bash as "a huge step change." Speaking about Outtake's Recon Agent, a cyber investigator built on Claude, he said the team had observed plenty of cases where a tool was failing, for example because of a network hiccup, and the agent found the right workaround and continued. He credited the successful outcomes to a harness (the agent's surrounding memory, tools, skills and guardrails) that was strong enough and left room for improvisation.